**Q: Before I commit, how is AI Fluency for Scientists organized? I'd like to see the overall outline.**

The Claude Academy course AI Fluency for Scientists (beta) is divided into six sections, in this order:

1. Lay the groundwork
2. Give AI the context and goals it needs
3. Build good habits for working with AI
4. Learn to work agentically
5. Find the edge of Claude's evolving capabilities
6. Set benchmarks for the progress that matters to you

The sequence starts with planning how you will collaborate and what you will share, moves on to context and working habits, then covers handing over whole workflows. It closes with exploring how far AI can go today and measuring new models against your own tasks.